An AI coding agent that needs Apollo's official documentation, or the Apollo Connectors specification, can reach both directly through a single hosted MCP server. That server is called Apollo GraphOS Tools. Anyone looking for it among the plugins in the Claude marketplace will find it under the title "GraphOS MCP Tools", with an "Add to Claude" link on the listing page.